The ib-check-deck skill, Anthropic's investment banking deck checker in the Pitch Agent plugin, begins by having Claude pull text from every slide while tracking which slide each line came from. Every finding needs slide-level attribution, as in the skill's sample wording: "$500M appears on slides 3 and 8, but slide 15 shows $485M". Claude is then told to write the extracted text to a file so the number-checking script can process it. The skill's stated reason is that a 30-slide deck is too much to hold in working memory reliably.